**Agents and End-Customers in Amazon Q in Connect: A Comparison**

Amazon Connect uses Claude to power Amazon Q in Connect, its AI-driven customer service assistant. The assistant serves customer service agents and end-customers, and Anthropic's case study on the product lists what each group receives.

| | Customer service agents | End-customers |
|---|---|---|
| Need | Real-time support to resolve complex issues | Immediate self-service across voice and digital channels |
| Main form of help | Real-time AI assistance for complex customer inquiries | Instant, conversational self-service across multiple channels |
| Working out the issue | Automated documentation search that surfaces relevant information | Natural language understanding that disambiguates complex issues |
| Use of history and context | Suggested responses based on customer context and history | Personalized responses and recommendations based on their history and context |
| Next step | Recommended actions for the agent to take | Seamless handoff to an agent when needed |

The two columns differ in who receives the output. On the agent side, the assistant suggests responses and recommends actions to a human agent. On the self-service side, it converses with the customer directly and passes the contact to an agent when one is needed.

Three capabilities are shared by both groups. Real-time response analysis automatically identifies customer intent. Multi-turn disambiguation clarifies complex needs through dialogue, that is, over several exchanges in a conversation. Customizable prompt templates let a business reflect its unique voice, policies and workflows.